The controller at a manufacturing firm asks for Claude spend per cost center. A developer has already labeled the claude.ai projects and is about to build a page that sums the numbers.

claude.ai already shows these totals for Claude Enterprise organizations. The labels are project tags, each a tag key such as `cost_code` plus a value such as `CC-4410`. Open the spend by project or tag page under **Organization settings**, at claude.ai/admin-settings/usage/projects, and group by the tag key. Two projects that both carry `CC-4410` add up to one total.

The page's totals include tags on chats and sessions as well as tags on projects, which matters when comparing them with a home-built report. Setting the tags from the firm's own systems uses the Admin API for project tags, in beta for eligible Claude Enterprise organizations.